The monthly spend limit, auto-reload, and usage alerts are the three controls for usage credits, the pay-as-you-go option on Claude Pro, Max, and Ultra plans. The monthly spend limit caps how much goes to credits each month; it is set with "Adjust limit" in Settings > Usage, and "Set to unlimited" removes the restriction. Auto-reload, available only on the web, purchases more credits when the balance drops below a threshold the user chooses. Usage alerts send notifications when the user is approaching usage credit limits.